**Troubleshooting entry: four mistaken assumptions about Claude Cowork**

These are beliefs that can stop someone from using Claude Cowork, the product in which people work together with Claude on tasks. Each one is followed by a correction.

**"I am away from my desktop, so Cowork is out of reach."**
Desktop is one of three options. Claude Cowork can also be used on the web and on mobile, so being away from a desktop does not by itself rule it out.

**"Cowork must be a different assistant from the Claude I chat with."**
The Claude Help Center addresses this directly. It says that Claude Cowork and chat are one Claude.

**"Cowork has no browser."**
It does have one. A built-in browser is included in Claude Cowork.

**"Browser use in Cowork cannot be arranged for my organization's plan."**
Check which plan the organization has. For Team plans and Enterprise plans, browser use in Claude Cowork can be set up.

**Quick check before asking for help**

- For a device question, remember the three platforms: web, desktop, and mobile.
- For a browser question, work out whether you are asking about using the built-in browser yourself or about setting up browser use for a Team or Enterprise plan.
- For a question about identity, the answer is that chat and Cowork are the same Claude.